**How a skill becomes available in the Claude Agent SDK**

A skill is a capability packaged as a `SKILL.md` file, and the Claude Agent SDK makes it available once that file exists. It can then run in two ways. Claude invokes it on its own when a request matches the skill's description. The developer can also dispatch it directly by sending `/<name>` as the prompt, so a skill named `security-check` runs when the prompt is `/security-check`. Discovery depends on the `user` and `project` setting sources, which default `query()` options load.